Resending settings that an agent already holds does not advance any counter in Claude Managed Agents; the caller simply gets the present number back. Only a real difference, such as a reworded system prompt, moves the number up by one, from 4 to 5 for example, and the state recorded under that number can never be altered afterwards. This counter, which begins at 1, is the agent's version, and the call that increments it is the agent update, `POST /v1/agents/{id}`.